**Beginner question: my build server shows an internal address like 10.1.2.3. Is that the one to give Claude's IP allowlist?**

No. That address belongs to a private range (`10.0.0.0/8`), and the IP allowlist, a beta feature for Claude organizations, takes public addresses only. For each covered request, Anthropic compares the request's public IP address with your list and denies the request if it isn't allowed.

What you need is the address that the server's traffic leaves your network from. Find that public address and enter it, either alone in the form `203.0.113.5` or as a CIDR range in the form `203.0.113.0/24`. The same rule applies to every other network you list: use the outbound public addresses and leave private ranges out.